**Q: New to this. How should I name a matter in the claude-for-legal corporate-legal plugin, and what happens if I pick a name I've used before?**

Each matter is identified by a slug, a short name written in lowercase with hyphens. The `matter-workspace` skill gives `acme-msa-2026`, `zenith-renewal` and `vendor-xyz-nda` as examples. When you run `/corporate-legal:matter-workspace new <slug>`, the skill has Claude confirm that the slug is not already present in `matters/<slug>/`, where open matters live, or in `matters/_archived/<slug>/`, where closed ones go. If it appears in either location, Claude is to ask you to pick a different slug.